**`tool_use_id` in a programmatic `tool_result`**

A `tool_result` block answers one tool call, and its `tool_use_id` says which. In programmatic tool calling on the Claude API (calls made from code run by the code execution tool, `code_execution_20260120` or later), the value is the `id` of the programmatic `tool_use` block, such as `toolu_def456`. It is not the ID of the `server_tool_use` block that holds the code, such as `srvtoolu_abc123`. Here `content` is a string of JSON rows, shown as a Python SDK block:

```python
{
    "type": "tool_result",
    "tool_use_id": "toolu_def456",
    "content": '[{"customer_id": "C1", "revenue": 45000}, {"customer_id": "C2", "revenue": 38000}]',
}
```